`MAX_WAIT_SECONDS` and `MAX_IDLE_SECONDS` are the two time limits in Anthropic's Python async tool loop tutorial for the Claude Messages API:

```python
MAX_WAIT_SECONDS = 600
MAX_IDLE_SECONDS = 1800
```

The first limits a single wait and is passed as `max_wait_seconds` when the `wait` tool is declared. The second limits how long the loop waits for a background call to finish after Claude ends its turn. Both numbers are the program's own choices. In another application, the idle limit should be longer than the slowest tool takes.